# Decision guide: getting per-user Claude Code numbers

The right tool depends on how your organization accesses Claude Code and on whether you want a screen, a file, or an API.

| Your setup | What you need | Use |
| :- | :- | :- |
| Teams plan | Token usage and estimated spend per user and model | Spend report CSV export |
| Enterprise plan | Per-user usage and cost by API, across Claude surfaces | Enterprise Analytics API |
| Teams or Enterprise | Daily active users, sessions, contribution metrics | claude.ai/analytics/claude-code |
| Claude Console (API) | Spend and lines accepted per member | Console dashboard |
| Claude Console (API) | Daily per-user metrics by API | Claude Code Analytics API |
| Claude Console (API) | Each person's usage on the Cost or Usage page | **Group by** set to **User** |

Check the prerequisites before choosing.

- **Enterprise Analytics API:** a Primary Owner enables it and creates the key.
- **Claude Code Analytics API:** calls need an Admin API key.
- **Group by User:** your Console role must be able to see every member and workspace, as Admin can. Usage with no person behind it, a service account's for example, is labeled **No user**.
- **Spend report in org analytics:** the data updates daily. On Team plans and seat-based Enterprise plans (Standard and Premium seats), it covers usage-credit spend and is unavailable until an Owner turns usage credits on.

The claude.ai analytics dashboard measures adoption, and its CSV export contains contribution data. For estimated spend on those plans, go to the spend report.

The two APIs have similar names but serve different setups: the Enterprise Analytics API is for the Enterprise plan, and the Claude Code Analytics API is for organizations using the Claude Console.